**Finding built-in tool results in a Bedrock thread**

A client that collects built-in tool results from a Claude Managed Agents thread on Amazon Bedrock can miss some if it checks for only one event type. When a thread's events are listed through the beta List Session Thread Events endpoint, the outcome of a built-in tool call may show up under either of two names. One is `agent.tool_result` and the other is `user.tool_result`, so a filter on event type should accept both.